Two years into a protein purification strategy, a biochemist learns that the approach cannot work. She wonders whether anything useful can come from the dead end.

The Adversity Response Planning skill in Anthropic's Bio-Research plugin argues that adversity is opportune and gives five reasons. It forces deep thinking about alternatives. It removes sunk-cost bias, the pull to continue because of effort already spent, since the path is blocked anyway. It often leads to better projects than the original plan. It develops critical problem-solving skills. It makes the researcher resourceful.

The second reason bears most directly on her case: the two years no longer argue for staying on the route, so she can weigh other routes on their merits. The skill says "often", so a better project is a frequent result and not a guaranteed one.